An evaluation specialist receives untidy program documents in three languages and must produce summaries that donors can compare. Each program seems to measure success in its own way.

Prosper Global's monitoring, evaluation, and learning (MEL) team knows the problem. Nayid Orozco, the organization's AI Solutions and Delivery Manager, said in Anthropic's "Claude for Nonprofits" Q&A that a core challenge has been establishing consistent analytical frameworks across more than 200 programs.

Orozco listed the work the team does with Claude. It builds and refines logic models, which are key to program and strategy design. It develops indicator frameworks, which set the metrics for measuring outcomes. It processes datasets and runs statistical analysis in real time. It also turns messy source material into program evidence summaries, often across English, Spanish, and French, ready for donor reporting and data-driven decision making.